To log which model declined a request and which one took over, scan the content of the Claude API response. Under beta server-side refusal fallbacks, where a declined `claude-fable-5-2` request is re-run on another model, every model that ran and declined this turn leaves a block of type `"fallback"`. The Python SDK spells the declining side `from_`, with a trailing underscore, and the continuing side `to`.

```python
switches = [
    (block.from_.model, block.to.model)
    for block in response.content
    if block.type == "fallback"
]
```